Desktop isolation is the first safety step for the Anthropic TypeScript SDK's beta computer toolset (`computer_toolset_20260801`) on anything but a throwaway machine. Give each session its own container or VM. Put no credentials and no host mounts in it, and allow network egress only to the hosts that the task needs. The model loop, the toolset object (your `BetaAbstractComputerToolset20260801` subclass) and the API key all stay outside the container or VM.